**I was told `inferenceGatewayAuthScheme: "sso"` stops working on October 7, 2026. Do we have to rewrite our Claude Desktop gateway configuration?**

That depends on the version your computers run. For third-party deployments, Claude Desktop v2.26454.0 (2026-10-06) removed the end date for `inferenceGatewayAuthScheme: "sso"` in that release and later ones. If `inferenceCredentialKind` was not set, those releases kept reading `sso` as `inferenceCredentialKind: "interactive"` after October 7, 2026.

What you were told held for earlier releases, which still stopped accepting `sso` on that date. The extension therefore reached only computers on v2.26454.0 or later, and the mapping applied only when `inferenceCredentialKind` was left unset.